The written-consent skill in Anthropic's corporate-legal plugin (anthropics/claude-for-legal) is set up to raise a flag automatically when a board action looks like a major one-off, such as an M&A transaction or a financing round. On its own the flag blocks nothing, and the user can proceed. It serves as a prompt to consider whether a clean draft adapted from precedent is sufficient for that action. A major-action consent without a same-day signature request goes through the normal flow, carrying the "Outside counsel review recommended" flag with no hard stop.